An engineer at a language school sees untranslated speech appear in his console, yet the function he supplied to collect text never receives those lines. He suspects a wiring mistake.

That behavior is how the Zoom plugin's Windows Meeting SDK captions example (anthropics/knowledge-work-plugins) is written. Its two live transcription handlers differ. `onOriginalLanguageMsgReceived` only prints the untranslated text with an `[Original]` prefix and calls no callback. `onLiveTranscriptionMsgInfoReceived` prints complete messages with a `[Transcription]` prefix and then, if the transcription callback `m_onTranscription` is set, passes it the wide-string text and the speaker ID. His function therefore sees only the second handler's messages.

```cpp
// in onOriginalLanguageMsgReceived
std::cout << "[Original] " << utf8 << std::endl;

// in onLiveTranscriptionMsgInfoReceived
std::cout << "[Transcription] " << utf8 << std::endl;

if (m_onTranscription) {
    m_onTranscription(wstr, speakerId);
}
```